A law student in Jakarta hears that someone built a legal website for Indonesia during a coding contest and later gave a conference talk about it. She wants to watch the talk but knows neither the speaker's name nor the event.

The talk is "How I built a legal platform for 280 million people at the Claude Code Hackathon," a session at Code w/ Claude 2026 Tokyo. The speaker was Ilham Firdausi Putra of Pasal.id, and the session was on the Builder stage, in the 14:00 – 14:30 slot, Japan Standard Time. The agenda also had a Founder stage, so the stage name helps when looking through the list of sessions. Keynotes, demos, and conversations recorded at Code w/ Claude 2026 Tokyo are offered for replay on claude.com, and she can look there using the title and the speaker's name.